At the top of its instructions to Claude, a conference-schedule chatbot prints the current time, followed by hundreds of session descriptions. Its developer enabled reuse of that long text between requests, yet `response.usage.cache_read_input_tokens`, the count of tokens served from cache, stays at zero.

The cause lies in how prompt caching in the Claude API works. It is a prefix match: a byte change anywhere in the prefix invalidates everything after it. A `datetime.now()` value in the system prompt differs on each call, so the session descriptions behind it are invalidated too.

The fix is structural. Freeze the system prompt, keep tools in a deterministic order, and place volatile content after the stable text. In Python:

```python
response = client.messages.create(
    model="claude-opus-5-6",
    max_tokens=16000,
    system=[{"type": "text", "text": SESSIONS,
             "cache_control": {"type": "ephemeral"}}],
    messages=[{"role": "user", "content": f"It is {now}. What starts next?"}]
)
```